A car-rental booking site keeps one Anthropic organization for staging and another for production. Its release engineer wants the cleanup script to print which organization it is connected to before it touches anything.

Claude Platform's Admin API, which manages the organization itself and does not send messages, returns organization info from `GET /v1/organizations/me`. In the Python SDK (releases from August 26, 2026 on), that is a single call:

```python
org = client.beta.organization.retrieve()
print(org)
```

From a shell, the `ant` CLI does the same job:

```bash
ant beta:organization retrieve
```

The default client reads its credential automatically: an Admin API key (`sk-ant-admin...`) from `ANTHROPIC_API_KEY`, or an `org:admin` OAuth token from `ANTHROPIC_AUTH_TOKEN`. When both variables are set, the SDK and the CLI use the API key.